**An empty `input_transformations` array after an intentional edit**

`input_transformations`, which the Claude API returns under the `thinking-binding-controls-2026-08-01` beta header, should list the thinking blocks that sit after a change you made on purpose. If it lists none, check whether the history holds a `thinking` block at all. With adaptive thinking, a model such as `claude-opus-5-6` can skip thinking on an easy prompt, which leaves no block to fail the prefix check. Give the test prompts that make the model think, for example asking it to count the positive integers below 500 that have exactly 6 positive divisors.